**Empty `docker ps` output after a coffee break**

*The agent told me its hostname was `cma-sandbox-` something. Ten minutes later I looked for that container and found nothing. This is self-hosted Claude Managed Agents on Compose. Is the session broken?*

It isn't. A sandbox container exits about a minute after a turn ends, and the session's next message starts a new container. After ten idle minutes, an empty list is normal.

To catch a container while it is alive, leave the chat open and ask the agent to run `hostname` again. While it replies, run this in the terminal that you use for `docker compose`:

```bash
docker ps --filter label=cma-server.sandbox
```

The label filter limits the output to the stack's sandbox containers, and the list shows the container that the agent reports.